A site reliability engineer at a furniture retailer has a puzzling ticket. The company's LLM gateway serves `claude-opus-5` and lists it, yet buyers find no dropdown at the bottom of the chat pane in their mailbox. Calling the model list herself, she waits about eight seconds for a reply.

That delay matters. In Claude for Outlook on a gateway that uses `gateway_api_format: anthropic`, the model menu depends on the answer to `GET /v1/models`, and that request must answer a user's token successfully within 5 seconds.

She speeds up the endpoint and repeats the test with an ordinary user's token until it succeeds inside that limit. Then she asks each buyer to close the Claude pane, select an email, and select the Claude button again, because the add-in reads the gateway's model list each time the pane loads.